**An approved link that redirects somewhere else**

A URL can start on a permitted domain and redirect to a host you never approved, so checking only the requested address leaves a gap. Closing it takes a restriction enforced at the network layer plus a second check of the host once redirects have finished. Loopback, link-local and private ranges should stay blocked too, unless the task requires them. In the Claude API's browser use tool (`browser_toolset_20260801`), this restriction is the domain allowlist, and the post-redirect check goes in your application's `navigate` handler.